The **Look** and **Move** pads sit next to an Apple Vision Pro simulator's screen in the iOS Simulator pane of Claude Code Desktop (public beta, macOS). Clicking an arrow on **Look** looks around the simulated room, as does right-dragging or **Control**-dragging on the screen, or pressing **Option** with an arrow key. Clicking an arrow on **Move** goes forward, back, or sideways, as does scrolling on the screen or pressing **Option+Shift** with an arrow key. Click the screen before using the keyboard shortcuts. The **Reset view** arrow between the pads restores the starting view. Claude Desktop v18.35363.0 or later is required.